A new git worktree is a fresh checkout, so untracked files such as `.env` are missing from it by default. When Claude Code creates worktrees and you want certain gitignored files carried over, list them in a file named `.worktreeinclude`. There is no global version of this file: it belongs to a single project, lives at the root of the repository, and is committed with it.